Calling the Claude API through the SDK from code that runs in a browser has been supported since August 22, 2024. Two pieces make it work. On the API side, responses carry CORS (cross-origin resource sharing) headers. On the developer's side, the feature has to be turned on when instantiating the SDK, and the setting that does so is:

```
dangerouslyAllowBrowser: true
```